A voice assistant for board-game rules passes Claude's streamed answer to a speech engine, and the engine sounds best with whole passages. Today the code splits on punctuation and hopes for the best.

A streamed Claude response is made of content blocks, and each block reports three kinds of event. `content_block_start` fires when a text or tool_use block begins. `content_block_delta` fires for each token or chunk of new content. `content_block_stop` fires once that block is finished. The assistant can reset a buffer on the first, fill it on the second and speak it on the third, as in this TypeScript SDK loop:

```typescript
const stream = client.messages.stream({
  model: "claude-opus-5-6",
  max_tokens: 64000,
  messages: [{ role: "user", content: "Explain castling" }],
});

let passage = "";
for await (const event of stream) {
  if (event.type === "content_block_start") passage = "";
  if (event.type === "content_block_delta" && event.delta.type === "text_delta") {
    passage += event.delta.text;
  }
  if (event.type === "content_block_stop" && passage) speak(passage);
}
```

`speak` stands for the app's own speech call.